**Q: I heard the Dx Reporting plugin for Claude only helps you lay out reports, and that you're on your own for exporting them. Is that accurate?**

No, export is part of what the plugin covers. According to its Claude marketplace listing, Dx Reporting handles export to PDF, XLSX, DOCX "and more." The same listing describes a wider scope for its DevExpress XtraReports skills: creating reports at runtime, integrating the report viewer and designer into both web and desktop applications, making safe edits to `*.Designer.cs` files, report storage, and customization. Layout work is one item among several, and output formats appear explicitly in the plugin's description.